**Q: Zoom MCP says `Access token is required` (`-32001`). Why?**

The connector bundled with the Zoom plugin for Claude has no token available, so it sends no Authorization header to the Zoom MCP endpoint. The plugin's troubleshooting guide, in the anthropics/knowledge-work-plugins repository, gives a two-step fix. First, set the `ZOOM_MCP_ACCESS_TOKEN` environment variable to your access token:

```bash
export ZOOM_MCP_ACCESS_TOKEN="YOUR_ACCESS_TOKEN"
```

Second, restart Claude Code or re-enable the plugin. Pay attention to the message text as well as the number, because the code `-32001` also accompanies a different error, `Invalid access token`. The wording `Access token is required` points specifically to a token that is missing.